An operations manager wants several alerts investigated at once, and she is tired of every new conversation with an agent starting from nothing. She asks what handles each problem.

Anthropic's "Ship Your First Managed Agent" workshop teaches two Claude Managed Agents features for this. Multiagent is a coordinator with a roster of agents, each running as a thread. In Part 2, an incident commander opens one thread per page, and each thread is an investigator with its own context.

Memory stores are persistent folders mounted into the session, either read-only or read-write. Part 3 mounts one of each kind: team history, read-only and seeded from `memory-seed/`, and the agent's notebook, read-write and empty to start. Memory attaches when a session is created, so she starts a new session to use it.